A user who wants to know whether a Claude marketplace plugin for AEO and Google AI Overviews ships with a network client or telemetry can find one explicit answer. No network client and no telemetry are built in, and what is provided is written guidance only, according to the listing for the AEO & AI Overview Optimizer plugin by Automations.app.